**How to log a Claude API 429 so that it can be diagnosed later**

A log line that says only "429" hides the cause. HTTP 429 (`rate_limit_error`) can come from a per-minute request or token limit, from the usage tier's monthly spend cap, or, on Claude Opus 5.6 and Claude Sonnet 5.6, from using up the organization's share of time for compiling JSON output schemas.

1. Record `retry-after`, the seconds to wait before retrying, and note when it is missing.
2. Record every `anthropic-ratelimit-*-limit` header (your limits) and every `anthropic-ratelimit-*-remaining` header (quota still available).
3. On the Messages API, record `error.details.error_code`.
4. Record the model and the platform.

This plain Python function takes lowercase headers and the parsed JSON body of a Messages API response:

```python
def describe_429(headers, body):
    details = body.get("error", {}).get("details") or {}
    code = details.get("error_code")
    return {
        "retry_after": headers.get("retry-after"),
        "ratelimit": {k: v for k, v in headers.items()
                      if k.startswith("anthropic-ratelimit-")},
        "error_code": code,
        "spend_cap": code == "enforced_spend_limit_reached",
    }
```

When `spend_cap` is true, expect `retry_after` to be empty, because a spend-cap 429 has no such header. Stop resending, since attempts fail until access resumes.

Step 4 matters because a 429-only log misses one case. The schema compilation shortfall on Claude Opus 5.6 and Claude Sonnet 5.6 is a 429 on the Claude API, whereas Amazon Bedrock and Vertex AI report it as a 529. On those two platforms, log 529s with equal care.